**A missing AWS region and an unawaited parse after a Python SDK upgrade**

An app that never configured an AWS region used to land in `us-east-1` by default. From Anthropic Python SDK v1.0 on, that fallback is gone and `AnthropicBedrock` raises an error, so the region has to be configured. A second change affects async code that reads raw responses: parsing is now an awaited step. Where `response` came from `.with_raw_response` on the async client, write:

```python
await response.parse()
```